**Q: "The connection to Claude Code ended" in VS Code. I assume the conversation is dead and I have to open a new one?**

No, you can stay in it. Send the message again: in the Claude Code VS Code extension, your next message starts a fresh `claude` process, and that process resumes the conversation.

If the message keeps coming back, something may be ending the process repeatedly. The notice itself carries no underlying error, so open a terminal in the same project and run:

```bash
claude
```

A failure that keeps ending the process usually reproduces there, and the terminal shows its real error message, which gives you something specific to troubleshoot.